The Growthbook plugin's listing in the Claude marketplace offers four sample requests for Claude. The first is "Create a feature flag called `new-checkout` that defaults to `false`." The second is "Summarize my last 20 experiments." The third asks for an A/B test comparing two checkout button colors, with `#007bff` for the control and `#28a745` for the variation. The fourth is "Search the GrowthBook docs for how to set up a fact metric."